Turning a chaotic Slack chat into action items, filing a ticket or running the numbers are requests a team member can make by mentioning @Claude in the thread or channel. The thread can be long and untidy: Claude works from the context the participants already share and responds to the decisions and open questions in it. Anthropic's product for doing this is Claude Tag.